Managed Agents became the default foundation for agents built with one Claude Code skill as of version 2.1.326 (November 16, 2026). The deciding question was who would host the agent loop. A developer who wanted to host it personally was excepted from the default, and other agents were built on Managed Agents. The skill that changed was `/claude-api`.